**Release announcements that read like a wall of text**

A developer drafting product announcements through the Claude API might find the Claude Fable 5.1 versions harder to skim than those from Claude Fable 5. The vocabulary is usually fine, because stock phrases and unexplained jargon are rare in Claude Fable 5.1's writing. What sometimes changes is density, with sentences that run on longer and paragraphs that break less often. Defining the unwanted style for the model helps. That style is called mannered prose, and an instruction describing it can go in the system prompt, although a user message is the better place.